Revocation or expiry of a certificate authority (CA) on a Claude Enterprise MCP tunnel is fixed by replacing the tunnel's CA. A CA of your own that nobody ever added has a different fix: an Owner adds it to the tunnel. Either situation can cause `tls handshake failed` to appear in the proxy's log on every request. Start the diagnosis by printing the CA fingerprint and comparing it with the section of the tunnel's page named **Certificates**.